**`oauth-wag+jwt` and `managed_agents`: marker values in a grant**

`oauth-wag+jwt` is the `typ` header value of a workload authorization grant, the beta JWT that Anthropic signs for agents in Claude Managed Agents. `managed_agents` is the value of its `platform` claim. The documented example header also lists the algorithm and key identifier:

```json
{
  "alg": "ES256",
  "typ": "oauth-wag+jwt",
  "kid": "key-..."
}
```

An authorization server checks `typ` before it issues an access token.